A solar-panel installer's quoting tool talks to Claude through a thin HTTP helper. The developer planned to send the opt-in header once, when creating an agent, and leave it off the later calls.

That plan doesn't fit, because some beta APIs on the Claude API are tied to specific endpoints and need their own value in the `anthropic-beta` header on every request. For Claude Managed Agents, calls to `/v1/agents`, `/v1/sessions` and `/v1/environments` carry:

```http
anthropic-beta: managed-agents-2026-04-01
```

For MCP tunnels, calls to `/v1/tunnels` carry:

```http
anthropic-beta: mcp-tunnels-2026-06-22
```

Only raw HTTP callers add these. The SDK's `client.beta` namespace (`client.Beta` in C# and Go, `client.beta()` in Java and Rust, `$client->beta` in PHP) attaches them automatically. The Managed Agents value shouldn't be set globally: Claude API memory store endpoints use `agent-memory-2026-07-22` in its place.